`secrets.token_urlsafe` from Python's `secrets` module produces the random values for a pushed authorization request in Sign in with Claude (beta), where the back end sends sign-in values directly to `auth.claude.com`. `state` and `nonce` use the argument 32, and the code verifier uses 64. The code challenge is derived from the verifier with authlib.

```python
import secrets
from authlib.oauth2.rfc7636 import create_s256_code_challenge

state = secrets.token_urlsafe(32)
nonce = secrets.token_urlsafe(32)
code_verifier = secrets.token_urlsafe(64)
code_challenge = create_s256_code_challenge(code_verifier)
```